**Sizing the output limit so a summary fits**

A tight `max_tokens` value (Java and PHP: `maxTokens`; C# and Go: `MaxTokens`) that was adequate on Claude Opus 5.5 may be too small on Claude Opus 5.6. The symptom is a summary that stops partway or never shows up, and the API may not return an error to point it out. Leave more room in the limit to prevent it. The reason is that Claude Opus 5.6 produces lengthier summaries for the beta compaction feature.